`anthropic-sdk-php` is the GitHub repository of the Anthropic PHP SDK, found at `https://github.com/anthropics/anthropic-sdk-php`. The SDK includes beta support for Claude Managed Agents. With `$client` holding the SDK client, agents are reached through two arrow accesses:

```php
$client->beta->agents
```

The parameter classes that the PHP SDK defines for Managed Agents begin with `BetaManagedAgents`, written as the pattern `BetaManagedAgents*`. The class definitions and method signatures for these beta bindings are in the same repository.